The term setup repairs covers, among other things, running setup again for an MCP tunnel in Claude Enterprise. The setup component is the part of the tunnel stack that can create the tunnel's certificates and add its certificate authority (CA) through Anthropic's tunnel certificate API, which is in beta. That component works with a setup token, which lasts 1 or 7 days and which an Owner revokes once setup is done. A repeat run is one repair; revoking an unused CA is the other.